A land surveying firm drafts field reports with Claude and encrypts retained content with a key it manages in its own cloud account. Its developer wants evidence, from outside Anthropic's systems, of how that key is being used, and considers building a custom monitor.

For organizations using customer-managed encryption keys (CMEK), that evidence already exists. The cloud key management service (KMS) audit log records Anthropic's use of the key: CloudTrail, Cloud Audit Logs, or Azure Monitor. It independently confirms key usage patterns.

Its limit matters when he names the report. The KMS log is not a per-read record of human access, because keys are cached for short periods during operation. To list individual views by Anthropic personnel, he reads `anthropic_access` events from Access Transparency on the Compliance API Activity Feed, and keeps the KMS log for the broader question of key usage.